When the Anthropic API stops accepting an `anthropic-beta` header value that a Terraform-managed spend limit sends, the remedy is to correct the list of values and then run this command:

```shell
terraform apply -refresh=false
```

That list is the optional `betas` argument (List of String) of `anthropic_beta_spend_limit` in the Anthropic Terraform provider. It adds header values on top of the provider-level `betas`, and an edit that touches nothing else is applied as an in-place update.